**What is MyGeotab MCP? A coworker told me to look for it on claude.com, and I have no idea what it's for.**

MyGeotab MCP is a plugin listed in the Claude marketplace on claude.com. It brings a fleet's live data from MyGeotab into Claude, so that you can work with that data inside a conversation. The listing's tagline is "Bring your fleet into Claude — analyze, manage, and act." According to the listing, the plugin covers both reading and doing: you can monitor vehicles and analyze trips, and you can also set up zones and rules, acknowledge faults and generate reports. The listing page has an "Add to Claude" link and names 24 tools.